The term "settle event" in Claude Managed Agents names four event types: `user.tool_confirmation`, `user.tool_result`, `user.custom_tool_result` and `user.interrupt`. What they share is that they resolve work already under way instead of starting something new. The category matters because a session paused at its budget (`budget_reached`) or waiting on the client (`stop_reason: requires_action`) accepts only these, although with async tools a session waiting on the client usually accepts a `user.message` too.